An engineering manager at a logistics firm has a working set of test cases for a Claude app and wants a routine for keeping it useful now that customers depend on it. At the moment someone runs the cases by hand whenever they remember.

Claude Academy's lesson on evals in production lays out four steps for this, where an eval is a set of cases scored against expected answers:

1. Run a few cases on every pull request.
2. Keep a pull request from merging until it passes.
3. Run the full suite, meaning every case, as one batch through the Batch API.
4. Grade a sample of live traffic every night.

The first two steps catch a prompt edit that breaks answers before a customer sees it. The batch run costs half the usual token price. The nightly sample catches drift, a slow drop in accuracy as real inputs change.